"X should contain integers" and "layer not found" are scvi-tools errors that share one cause, according to the troubleshooting guide in the scvi-tools skill of Anthropic's bio-research plugin: scvi-tools requires raw integer counts, not normalized data. The first message typically means normalized values are sitting in `adata.X`, the main matrix of the AnnData object. The guide's quick fix is to point model setup at a layer named `counts`:

```python
scvi.model.SCVI.setup_anndata(adata, layer="counts")
```